Reviewing a pull request for a gym chain's iPhone app, Dmitri sees plenty of code for opening a support conversation and nothing for closing one. He wants to tell the author precisely what is missing.

The Contact Center iOS runbook in the partner-built Zoom plugin (anthropics/knowledge-work-plugins) covers this in step 5, "Confirm Cleanup + Upgrade Posture". For cleanup in a Zoom Contact Center integration it advises ending the channel session and releasing service resources cleanly. It also advises forwarding app lifecycle callbacks in iOS integrations.

The second item affects more than teardown. The runbook's decision tree lists lifecycle callbacks as one of the places to look when a rejoin or resume fails. Dmitri leaves three review comments: end the channel session, release the service resources, and forward the app lifecycle callbacks.